**Troubleshooting: the Claude Console shows no Claude Code usage**

*Applies to:* API customers using the Claude Console.

*Symptoms:* The team insights table in the Console's Claude Code dashboard reads "No team members found", or the Claude Code Analytics API, which returns daily per-user metrics to callers with an Admin API key, sends back no records.

*What the table normally shows:* Its **Members** column lists users and API keys with reported Claude Code usage in the date range chosen at the top of the dashboard, which defaults to the last 30 days. OAuth users appear by email address and API key users by key name. **Spend** (estimated API costs per user) and **Lines accepted** appear beside each member.

*Check 1: metrics logging.* The **Allow Claude Code metrics logging** setting may be off. An Admin or Owner needs to look at it on the Console page titled **Data privacy** or **Data controls**. An organization that uses Zero Data Retention should check how metrics logging affects it before switching the setting on. After turning it on, allow two days for Claude Code to start reporting usage.

*Check 2: telemetry opt-outs.* When the setting is already on and data is still missing, search the organization's managed settings for these variables, and ask developers to search their environments and settings files:

```
DISABLE_TELEMETRY
DO_NOT_TRACK
CLAUDE_CODE_DISABLE_NONESSENTIAL_TRAFFIC
```

A session that has opted out doesn't report usage. Unset whichever variable you find if you want those sessions to report.